**Q: Is it true that doing slow work inside onSessionJoin() can stall the rest of my Zoom Video SDK events on Windows?**

It is. The Zoom Video SDK relies on the Windows message loop to dispatch callbacks, and a blocking call inside a callback blocks that loop and prevents message processing. The Zoom plugin for Claude shows two wrong patterns, a long sleep and an infinite loop:

```cpp
void onSessionJoin() override {
    // This blocks the message loop!
    std::this_thread::sleep_for(std::chrono::seconds(10));

    // Or this:
    while (waiting) { }  // Infinite loop blocks everything
}
```

The plugin's fix has two parts: keep callbacks fast, and use async or threading for long operations.